`verbose` is a Boolean Claude Code setting, `false` by default, that appears in `/config` as **Verbose output**. Set to `true`, it shows every tool call's full input and output inline as it happens, which helps when debugging a hook, an MCP server or a long shell command. Any settings file can hold it, and a value in `~/.claude.json` from an older version applies when no settings file sets it. A `viewMode` value (the starting transcript view) or a sticky `/focus` selection overrides the key every session.

```json
{
  "verbose": true
}
```